**`inference_geo` on a Claude Managed Agents agent**

`inference_geo` pins the geography from which an agent's model requests are served. In the Python SDK it sits inside the `model` dict, next to the model `id`, in `client.beta.agents.create`. Accepted values are `"global"` and `"us"`, and the choice is bounded by the workspace's `allowed_inference_geos`. When compliance requires a specific geography, set this pin on the agent rather than relying on the workspace default.

```python
from anthropic import Anthropic

client = Anthropic()
MODEL = "claude-sonnet-5-5"
agent = client.beta.agents.create(
    name="residency-pinned agent",
    model={"id": MODEL, "inference_geo": "us"},
)
```